# What Claude Code does when `/loop` has no prompt

`/loop` is a bundled skill in Claude Code that runs a prompt repeatedly while a session stays open. The prompt is optional. Without one, Claude runs a built-in maintenance prompt that takes up three kinds of work in a set order on each iteration:

1. Unfinished work from the conversation is continued.
2. The current branch's pull request is tended: review comments, failed CI runs and merge conflicts.
3. When nothing else is pending, Claude runs cleanup passes such as bug hunts or simplification.

Before a run pushes or deletes anything, it goes through the session's permission checks.

The timing depends on what you type:

```text
/loop
```

```text
/loop 15m
```

The bare form lets Claude choose the interval dynamically. The second form runs the same maintenance prompt on a fixed 15-minute schedule. Dynamic intervals and the maintenance prompt work on every provider. On Amazon Bedrock, Claude Platform on AWS, Google Cloud's Agent Platform and Microsoft Foundry, or with feature-flag fetching turned off, both require Claude Code v2.1.248 or later.

You can replace the built-in prompt with a plain Markdown file named `loop.md`. It holds one default prompt, not a list of scheduled tasks, and it is ignored whenever you type a prompt on the command line. Claude uses the first file it finds: the project's `.claude/loop.md` wins when both exist, and `~/.claude/loop.md` covers any project without its own file. If neither exists, the maintenance prompt runs.